# Interview question: design a relay that turns raw Claude stream events into chat text

**Prompt.** A gateway calls the Claude Messages API over plain HTTP with `"stream": true` and forwards the reply to a chat window. Describe how it should read the server-sent events.

**A strong answer starts with the trade-off.** Anthropic recommends the client SDKs for streaming mode. A direct integration takes on event handling itself, which means following this sequence: one `message_start`; potentially several content blocks, each with `content_block_start`, potentially multiple `content_block_delta` events and `content_block_stop`; at least one `message_delta`; and a closing `message_stop`.

**It routes text by `index`.** Each delta names the `content` block it updates:

```sse
event: content_block_delta
data: {"type": "content_block_delta","index": 0,"delta": {"type": "text_delta", "text": "ello frien"}}
```

The candidate should notice that `"ello frien"` is cut mid-word at both ends. Fragments get appended to block 0 exactly as received, and a relay that adds spaces between them corrupts the text.

**It reads metadata at the right moment.** In a short exchange with `claude-opus-5-6`, the `message_start` event shows `"content": []`, `"stop_reason": null` and usage of `{"input_tokens": 25, "output_tokens": 1}`. The real stop reason, `"end_turn"` in that exchange, comes later in `message_delta` along with `{"output_tokens": 15}`. Token counts in `message_delta` are cumulative, so they are not summed across events.

**It has a default branch.** New event types may be added under Anthropic's versioning policy, so the relay must cope gracefully with a name it has never seen instead of dropping the connection.

**Bonus point.** Amazon Bedrock's `bedrock-runtime` endpoint does not stream plain server-sent events, so this design doesn't carry over to it unchanged.